**I keep my prompts short and general when I ask AI for classroom materials, since I figure details about my class would only clutter things. Good habit?**

Claude Academy's "AI Fluency for K-12 Educators" course recommends the opposite. It teaches that effective Description, the skill of communicating what you want so the model can act on it, provides specific context. The more you share, the better, and the course points to three areas: you as the teacher, your students' needs, and your teaching habits.

So "write a science reading" leaves out the context the course asks for. A stronger request says what grade and subject you teach, what your readers need from the text, and how you usually run that kind of lesson.